**One contract for frontend and backend: the shared package in the Canopy build plan**

Canopy is a JIRA-like project management application described in `prompts/canopy/BUILD_PLAN.md`, a project specification in the GitHub repository `anthropics/riv2025-long-horizon-coding-agent-demo`. The repository was built for the AWS re:Invent 2025 demo and is now archived and unmaintained.

The plan builds its API contract on Zod schemas, which describe the shape of each piece of data. The schemas in `shared/src/schemas/` are the canonical definitions of Canopy's core data entities. The field lists written out in the plan exist only as human-readable context. The coding agent is told always to import types from `@canopy/shared` and never to redefine them.

Two files build on those schemas. The first, `shared/src/types.ts`, holds the TypeScript types, and its header comment says that all of them are derived from Zod schemas and never defined by hand. Each type comes from `z.infer` applied to a schema:

```typescript
import { z } from 'zod';
import * as schemas from './schemas';

export type CreateProject = z.infer<typeof schemas.CreateProjectSchema>;
export type Issue = z.infer<typeof schemas.IssueSchema>;
```

The second file, `shared/src/endpoints.ts`, is a route map that ties each API route to its request and response schemas. It exports an object named `endpoints`, declared `as const`. Every entry has a `method`, a `path` and a `response` schema, and some entries also have a `body` or a `query` schema:

```typescript
export const endpoints = {
  createProject: { method: 'POST', path: '/projects', body: CreateProjectSchema, response: ProjectSchema },
  // ...remaining routes
} as const;
```

`CreateProjectSchema` therefore appears in both files. It supplies the `CreateProject` type in one and the request body of the `createProject` route in the other.